**Q: I'm the one on our team who reviews connectors before we add them to Claude, and I like to write down the exact identifiers. What tool names does the Medidata one expose?**

The Claude marketplace listing for Medidata's MCP Connector for Claude names three callable tools:

- `search_support_documentation`
- `get_ranked_sites`
- `get_supported_disease_areas`

The count can be confusing, because the listing's description also says the connector provides "two tools" for Medidata users. Those two are Platform Help, which queries Medidata's platform documentation about products like Rave EDC, Data Connect and Clinical Data Studio, and Predictive Site Ranking, which ranks clinical trial sites for Intelligent Trials customers during protocol planning. The three identifiers above appear separately, under the listing's "Tools" heading.